**inventory-planner: required fields per item**

For every item, the inventory-planner skill in Anthropic's Small Business plugin needs the SKU, name, units sold by date, current stock on hand, unit cost, unit price, vendor, and lead time if it is known. When lead time is missing, the skill has Claude ask for it once and remember it. Claude is also told to say what date the stock count is as of. The skill's reasoning is that a stock figure two weeks old produces a stockout date that is two weeks wrong.